Lotte Homeshopping, one of Korea's top home shopping operators according to Anthropic's case study, faced significant delays in its product launch process before it adopted Claude. The cause was a communication bottleneck between quality assurance (QA) teams and product partners. No product could go live until partners had verified test reports, documentation and regulatory compliance markings, and that verification involved time-consuming back-and-forth through multiple channels.